**Q: I think the Cloud SQL MySQL plugin has no verification label in the Claude marketplace. Am I remembering that right?**

No, the listing does carry one. On its Claude marketplace page, claude.com/marketplace/plugins/cloud-sql-mysql, the Cloud SQL MySQL plugin is marked "Anthropic verified." The mark appears alongside the plugin's description, which says that the plugin is for connecting to and interacting with a Cloud SQL for MySQL database and its data. If a colleague asks what status the marketplace shows for Cloud SQL MySQL, the exact wording to pass along is "Anthropic verified."